**"Lower group limit" and "Higher group limit" on Claude Enterprise plans**

"Lower group limit" and "Higher group limit" are the two options of the Multi-group spend limit setting, which decides the limit for a Claude Enterprise member who belongs to several groups with spend limits. Select "Lower group limit" to set a broad limit on a large group and create subgroups with tighter budgets. Select "Higher group limit" to set a conservative baseline on a large group and grant more headroom to specific teams. An individual spend limit overrides either result.